Ingrid, who was an actuary before law school, distrusts any study aid that sounds equally sure about everything. She asks how a tool reading her professor's old exams separates counting from guessing.

The exam-forecast skill in the claude-for-legal law-student plugin draws that line for Claude. Pattern analysis of exams clearly in front of it is stated with confidence: which subjects appeared, how many questions per topic, and how often policy came up versus rule application. Inferences about the upcoming exam are marked `[UNCERTAIN]` by default, because they are forecasts, not certainties. The skill gives the framing to use: "based on the [N] past exams you shared, [topic] appeared in [M]. Your upcoming exam may emphasize it, or the professor may rotate — use this as a weighting for review time, not a prediction."